**Why payroll mistakes get their own reference list**

An employee who gets shortchanged, or a pay period that gets paid twice, shows up directly in someone's bank account. On that ground, Anthropic's Small Business plugin treats payroll errors as something different from accounting errors. The plugin collects these mistakes in a reference file called "Gotchas," which belongs to its payroll-prep skill and lives in the `anthropics/knowledge-work-plugins` repository on GitHub.